**Q: I think while I talk, and Claude jumps in before I've finished my sentence. How do I stop it from cutting me off?**

In hands-free mode, the default in Claude voice mode (beta), Claude listens continuously and responds at natural pauses. If it keeps interrupting, you have three options:

- Pause less between thoughts.
- Switch to push-to-talk mode, where you hold a button while speaking and release it when finished. This gives you more control over when Claude listens.
- Move somewhere quieter if you can, since background noise sometimes causes false interruptions.

When an interruption does happen, just start speaking again. Claude will stop and listen.